"Staleness" is a task-design check in the eval-audit-and-sweep audit checklist, from Anthropic's "Picking the Right Model" workshop. It applies when tasks reference live facts: prices, dates, API responses, current events or library versions. In those cases the auditor should check when the golden answers (the expected answers used for grading) were last verified. Correct answers drift, so a model that gives the currently correct answer will be marked wrong against a stale key.